A meal-kit grocer's support agents use a small Claude-based tool to draft refund replies, its analysts run demand studies, and its engineers build the app. All of them have the same access, and the budget review can't say which group spent what.

On Claude Platform, giving each team its own workspace, a division of the organization, addresses both cost allocation and access control. Engineering gets a workspace with developer access. Data science gets one with its own API keys. Support gets one with limited access for customer tools. The Usage and Cost Analytics API then tracks usage and costs by workspace, which here means by team.

This layout relies on workspace roles and API keys. Both work differently on Claude Platform on AWS and on Claude Models on Google Cloud (Anthropic managed), so a grocer using either one should check how access works there before planning the workspaces.